**Gmail connector limitations**

Claude's Gmail connector can search and read emails, but it has three current limitations. Attachment content is not directly accessible through Gmail; Claude gets attachment metadata only. Some advanced Gmail filters may not be supported. Performance may also vary for large mailboxes, so people with a lot of mail may not see consistent performance.